Listings on a secondhand furniture marketplace often omit the brand and the condition. The developer copied fields from an OpenAPI file that marks them `"nullable": true`, and the Claude API returned a 400 error naming that keyword.

Structured outputs make Claude follow a JSON Schema, and OpenAPI's `nullable` isn't part of JSON Schema. An empty value is allowed in one of two ways. A plain field takes a type list that includes `null`, such as `"type": ["string", "null"]`. A schema that has `enum`, `const`, or `allOf` becomes one branch of an `anyOf`, with `{"type": "null"}` as the other:

```json
"brand": { "type": ["string", "null"] },
"condition": {
  "anyOf": [
    { "type": "string", "enum": ["new", "good", "worn"] },
    { "type": "null" }
  ]
}
```

Keep `type` inside the branches, because `anyOf` next to `type` returns a 400 error. On Claude 5.5 and earlier models, properties that allow `null` count toward the limit on union types.